**Q: What internal material has to stay out of a claude-code-playground pull request?**

A: Two items of the pre-flight checklist deal with this. That checklist is part of the pull request template, `.github/pull_request_template.md`, in Anthropic's GitHub repository anthropics/claude-code-playground. The two lines are:

```
- [ ] No internal codenames, go-links, internal URLs, Slack links or employee-only docs
- [ ] No secrets, internal email addresses, customer data or internal metrics
```

The first line bars names and pointers that belong inside the company: codenames, go-links, internal URLs, links to Slack, and documents meant only for employees. The second bars sensitive content: secrets, internal email addresses, data about customers and internal metrics. The longer checklist is kept in `_template/PREFLIGHT.md`.